**Does Claude Platform on AWS get the same model families for Resumable Messages as the Claude API does?**

One family is missing: no Claude Mythos model is listed for Claude Platform on AWS. The Resumable Messages beta, in which a single assistant turn can span several requests through a resumption token, covers eleven models on that platform's Messages API. From the Fable line, you get Claude Fable 5.2, 5.1 and 5. The Opus entries are Claude Opus 5.6, 5.5, 5 and 4.8. Sonnet contributes Claude Sonnet 5.6, 5.5 and 5, and Claude Haiku 5.5 completes the set. The Claude API itself additionally lists Claude Mythos 5.2, Claude Mythos 5.1 and Claude Mythos 5.